While moving a law-office intranet from PHP to Go, a developer searches Anthropic's legal summarization examples for the Claude API and finds nothing called `$summarizeLongDocument()` in the Go version. The function is there under a different spelling.

The examples define two functions. One has Claude summarize a single text. The other performs meta-summarization: it splits a long document into chunks, calls the first function on each, and combines the results. Their names depend on the language:

| Language | Single text | Long document |
| --- | --- | --- |
| Python | `summarize_document()` | `summarize_long_document()` |
| TypeScript, Go, Java | `summarizeDocument()` | `summarizeLongDocument()` |
| PHP | `$summarizeDocument()` | `$summarizeLongDocument()` |
| C# | `SummarizeDocument()` | `SummarizeLongDocument()` |

For the Go port, the names to look for are `summarizeDocument()` and `summarizeLongDocument()`. Both are functions written in the example code, which the developer adds to the intranet's own codebase.